Mateo is adding a triage subagent to his Python operations tool. It needs access to his team's ticket-tracker MCP server on top of whatever servers it already inherits, and he wants its memory tied to the project.

Two optional fields of `AgentDefinition` in the Python Agent SDK handle this. `mcpServers` lists MCP servers to add to any that the agent inherits, and each entry is either a server name or an inline `{name: config}` dict. `memory` sets the agent's memory source and takes `"user"`, `"project"`, or `"local"`.

```python
from claude_agent_sdk import AgentDefinition

triage = AgentDefinition(
    description="Triages new bug reports",
    prompt="Sort each report by component and severity.",
    mcpServers=["tickets"],
    memory="project",
)
```

Here `"tickets"` is his server's name. `mcpServers` is spelled in camelCase, like the other multi-word `AgentDefinition` fields, and a snake_case keyword raises a `TypeError`.